The platform team at a car rental firm hands a developer a short note: the new damage report summarizer must call Claude on Amazon Bedrock, at the `bedrock-mantle` endpoint. She writes in C# and needs to know which class to create.

Bedrock support for the Anthropic C# SDK lives in a separate NuGet package:

```bash
dotnet add package Anthropic.Bedrock
```

That package has two clients, and the endpoint decides between them. For `bedrock-mantle`, the class is `AnthropicBedrockMantleClient`. It takes a config object of type `MantleAwsClientOptions`, which is optional, so she can leave it out if she has nothing to configure.

The class with the shorter name, `AnthropicBedrockClient`, would be the wrong pick here. It is the client for Bedrock's other endpoint, `bedrock-runtime`, and the `InvokeModel` API.